Whether a board resolution is legally valid or sufficient is a judgment left to the attorney. A resolution appearing in draft minutes has been written in the company's house format, but its legal adequacy has not been determined by the tool that drafted it. This limit is one of the stated exclusions of the board-minutes skill, which Anthropic includes in its corporate-legal plugin in anthropics/claude-for-legal.